**Q: How do I tell Claude Tag where to run its sessions for a Slack workspace, and can that be our own infrastructure?**

Use `settings.environment_id` on the `anthropic_beta_claude_tag_slack_workspace` resource in the Anthropic Terraform provider. It is a string that names the environment Claude's sessions run in, and it accepts two kinds of identifier. One starts with `env_` and identifies an active environment of the organization. The other starts with `ccpool_` and identifies a self-hosted runner pool of the organization, with the condition that every member may use that pool.

Null clears the setting. If the workspace already stores an `environment_id` that names a restricted runner pool, the API refuses to clear it, and the apply fails and changes nothing.